The Zoom plugin's controller list for the Windows Meeting SDK v6.7.2, in Anthropic's knowledge-work-plugins repository, includes several specialized getters. `GetMeetingRawArchivingController()` is for raw archiving, `GetMeetingReminderController()` for meeting reminders and `GetMeetingRealNameAuthController()` for real name auth. `GetMeetingAANController()` is labeled Auto Accept Notification by the list. `GetMeetingImmersiveController()` covers immersive view, `GetMeetingDocsController()` documents, `GetMeetingIndicatorController()` meeting indicators and `GetMeetingProductionStudioController()` production studio.